**About eight seconds to cut the network**

About eight seconds is how long the emptied network rules took to take effect when the authors of the openshell-policy reference (anthropics/claude-quickstarts) tested their kill switch. Replacing a running sandbox's rules with none is not the first step. A ledger entry comes before it, after which covered Claude Managed Agents sessions are refused by the dispatcher hook and the proposal reviewer decides nothing for them. Only then are the covered OpenShell sandboxes stripped of rules and stopped, ending the worker and every tool it runs, and `user.interrupt` goes to each covered session so its turn ends. The command that does all this is `agentpolicy stop`.